# How to submit someone else's work to claude-tag-plugins

Anthropic's claude-tag-plugins repository on GitHub uses the Individual Contributor License Agreement v2.2 (`CLA.md`). In Section 5 of that agreement, a contributor represents that each Contribution, the agreement's term for original work intentionally submitted to Anthropic, PBC, is their own creation. Work written by another party follows a different route, set out in Section 7, "Third-Party Work."

1. **Keep it separate.** Send the third-party work to Anthropic apart from any Contribution of your own.
2. **State where it came from.** Identify the complete details of its source.
3. **Disclose the restrictions you know of.** Give the complete details of any license or other restriction of which you are personally aware. Related patents, trademarks and license agreements are listed as examples, and the list is not exhaustive.
4. **Label it conspicuously.** The marking reads as follows, with the third party named in the bracketed place:

```
Submitted on behalf of a third-party: [named here]
```

**If you later learn something new.** Section 8, "Notification," commits you to telling Anthropic about any facts or circumstances you become aware of that would make your representations in the agreement inaccurate in any respect. Discovering that something you submitted as your original creation was in fact written by someone else is one such case, because it contradicts the Section 5 representation.

**Support for your own work.** For the Contributions you did author, Section 6, "Support and Warranties," leaves support up to you. It is expected only to the extent you want to give it, and you can offer it at no charge, charge for it, or decline entirely.